An agency web lead named Sofia keeps client code in GitLab, content in a CMS and product catalogs on a commerce platform. She would like Claude to help run her sites without her team leaving those tools. The Claude Marketplace listing for Netlify Enterprise says it integrates with GitHub, GitLab, major CMS, commerce and data platforms, and the Netlify MCP server. According to the listing, the purpose of these integrations is that "Claude can build, deploy and manage sites inside your existing workflows." GitLab is named directly, so her repositories are covered, and CMS and commerce platforms appear as categories under "major" platforms. The Netlify MCP server sits in the same list of connections that, by the listing's account, let Claude do the building, deploying and site management within her team's current setup.